Daniel's prototype fetches a workflow's instruction file from a Model Context Protocol (MCP) server and pastes it straight into the prompt. He wants to know the proper order of steps before shipping.

The MCP Skills extension (`io.modelcontextprotocol/skills`) defines that order for a skill with a manifest, meaning a list of its files with digests and byte sizes. After server capabilities are discovered, the model or the user selects a skill by server and URI. The host then proceeds as follows:

1. It reuses the entry from `skills/list`, or calls `skills/get` if it has only the URI.
2. It retains the entry.
3. It obtains any required user approval for the skill and manifest.
4. It reads `SKILL.md` with `resources/read`.
5. It verifies byte size, digest and frontmatter.
6. It loads the verified instructions into the model with their server origin.